Customers who qualify for zero data retention (ZDR) and customers who don't each need their own newly created workspace on the Claude API, Claude Platform on AWS, and Claude Models on Google Cloud (Anthropic managed). An organization admin creates both and enables 30-day retention on the ineligible group's workspace, which can't carry protected health information (PHI) when a Business Associate Agreement (BAA) covers PHI only under ZDR. One existing workspace is unsuitable for both groups, and on the Claude API it's open to all users whose organization role permits API access: the Default Workspace.